An issue sitting in Done can move back to In Review, and one in To Do can skip straight to Done, when no restriction limits which workflow status may follow which. That unrestricted movement is the default specified for Canopy, a JIRA-like project management app: any status may transition to any other status. The rule comes from the workflow states part of `prompts/canopy/BUILD_PLAN.md`, the Canopy build plan in riv2025-long-horizon-coding-agent-demo, an Anthropic repository made for the AWS re:Invent 2025 demo and now archived.